**Plugin marketplaces that follow the newest version in Claude Desktop**

Some automatically installing plugin marketplaces in Claude Desktop track the newest version with no commit SHA in their entry. Private repositories with a credential gained this behavior first, on 2026-12-08 in v18.57950.1. Two days later, v19.9903.0 (2026-12-10) brought it to automatic entries hosted on an organization's own server and to four of Anthropic's marketplaces. An administrator who does not want one of those to install gives its `installationPreference` the value `available`. The managed configuration key that holds these entries is `allowedPluginMarketplaces`.